**I inherited a project on a really old Claude model, and it isn't one of the starting models offered for the Claude Opus 5.6 migration. Which path do I take?**

It depends on the model family. For an Opus model older than Claude Opus 4.1, treat your code as if it ran on Claude Opus 4.1: pick that model under **Migrating from** in the Claude Opus 5.6 migration guide, then apply its changes and checklist. Those include always-on thinking and the rejection of thinking budgets, sampling parameters and prefill.

For a Sonnet model older than Claude Sonnet 5, there is an extra stage. Follow the Claude Sonnet migration guide first, and only then work on the move to Claude Opus 5.6.